# Worked example: creating a Workspace with a key on Claude Platform on AWS

An engineer on Claude Platform on AWS creates a Workspace with a customer-managed encryption key (CMEK) and a user profile. CMEK must be enabled for the organization. On this platform, `external_key_id` for an AWS KMS key is the key's ARN, and the organization's own key must be a single-Region key in the Workspace's Region. A key outside the Workspace's AWS account can be attached only by updating an active Workspace.

The Create Workspace request goes to a regional host and is signed with AWS credentials:

```bash
curl https://aws-external-anthropic.$AWS_REGION.api.aws/v1/organizations/workspaces \
    -H 'Content-Type: application/json' \
    -H 'anthropic-version: 2026-10-21' \
    --aws-sigv4 "aws:amz:$AWS_REGION:aws-external-anthropic" \
    --user "$AWS_ACCESS_KEY_ID:$AWS_SECRET_ACCESS_KEY" \
    -H "x-amz-security-token: $AWS_SESSION_TOKEN" \
    -H "anthropic-workspace-id: $ANTHROPIC_AWS_WORKSPACE_ID" \
    -d '{
          "name": "Workspace Name",
          "external_key_id": "'"$KMS_KEY_ARN"'",
          "user_profile_id": "uprof_01SDCCSbTxrXDpWc1phhtcfK"
        }'
```

**First attempt.** The response is HTTP 400 with `key_profile_mismatch` in `error.details.error_code`. After this request, the External Key and the Workspace would not have had the same user profile. The two must share one profile, or both must have none, so the engineer corrects `user_profile_id` to match the key.

**Second attempt.** The response is HTTP 400 with `external_key_validation_failed`. Anthropic validated the External Key, the key did not pass, and the request was refused. The message gives a reason when one exists. Here it does, and the engineer fixes the problem that it describes.

**Third attempt.** The response is HTTP 409 with `external_key_changed`, which means that the external key changed while the request was validating it. The engineer sends the same request once more, and it returns 200 with the new Workspace.